The agent exists, the session is created, and nothing is happening. A bakery franchise's developer wants to hand over a job, checking tomorrow's production sheet, and cannot see where the instruction goes or where the answer comes back.

In Claude Managed Agents, a task reaches a session as an event. The PHP SDK call is `$client->beta->sessions->events->send()`, given the session ID and an `events` list. The event's `type` is `user.message`, and its `content` is a list of blocks rather than a bare string.

```php
$client->beta->sessions->events->send(
    $session->id,
    events: [
        [
            'type' => 'user.message',
            'content' => [['type' => 'text', 'text' => 'Check the production sheet for tomorrow']],
        ],
    ],
);
```

The agent's reply text arrives on the session event stream as `agent.message` events. That stream is opened with `streamStream()` and a streaming Guzzle transporter, and it should be open before the message is sent, because it delivers only events that occur afterwards.